**A coworker said his Claude Pro plan was cancelled and refunded automatically when he upgraded to Team. I subscribed on my iPhone through the App Store, so I'll get the same thing, yes?**

Don't count on that. In-place upgrades to the Claude Team plan work differently for Pro, Max, or Ultra subscriptions signed up for through the Apple App Store. The automatic cancellation and prorated refund your coworker described apply to subscriptions bought directly from Anthropic, and Google Play purchases have their own handling. Before upgrading, read the Claude Help Center article "Get started with the Team plan" for more information on App Store subscriptions.